# Worked example: reading a skill with thin client wrappers

A developer is adding skill support to an MCP client in Python. The client must read a refunds skill and browse the templates folder of a PDF skill. Both are served under the MCP Skills Extension (SEP-2640, created 2026-04-23), in which each file of an Agent Skill is an MCP resource.

**Confirm the declaration.** All servers that declare the extension implement `skills/list` and `skills/get`. The client therefore sends those methods only after it has seen the declaration. Clients older than the extension never send them.

**Read content and list a directory.** The proposal's non-normative guidelines recommend that SDK maintainers offer convenience wrappers named in skill terms, giving client authors a discoverable entry point and server authors an ergonomic way to declare skills. Two of its illustrative wrappers fit this job:

```python
content = await client.read_skill_uri(
    "skill://acme/billing/refunds/SKILL.md")
entries = await client.read_directory(
    "skill://pdf-processing/templates")
```

Each wrapper is thin, meaning one protocol call with a fixed URI pattern. The first line is a `resources/read` request, and it works whether or not the skill was ever enumerated. The second is a `resources/directory/read` request, which applies only to servers that declare `directoryRead`.

**Treat the result as untrusted.** The `content` value is instructional text bound for a model, so it is a prompt-injection surface. The extension sets security requirements because of this. Hosts must handle MCP-served skill content as untrusted model input and must tag it with the originating server's identity when it enters model context. A working connection to a server does not make that server's skill content authoritative.